**Q: I inherited a Managed Agents setup and have no idea where Claude credentials are hiding. What do I search for before moving API calls out of our `limited` sandboxes?**

Look in everything your Claude Managed Agents (beta) sessions use: files, repositories, agent prompts and deployments. The strings depend on the credential type:

| Search strings | What they reveal |
| --- | --- |
| `ANTHROPIC_API_KEY`, `sk-ant-`, `claude_code/routines` | API keys, Claude Code routine tokens |
| `ANTHROPIC_AUTH_TOKEN`, `ANTHROPIC_PROFILE`, `fdrl_` | Claude API access tokens |
| `ANTHROPIC_ENVIRONMENT_KEY`, `ANTHROPIC_WORK_SECRET` | Self-hosted worker credentials |

Go through your vault credentials as well, noting API keys from any Claude organization. Once you have the keys, trace each one to the code that uses it to call the Claude API from inside the sandbox.